# Shift handover: four open EFS tickets

These notes come from the support desk of a platform that offers Enterprise Frontier Safeguards (EFS), a Claude Platform program, to its own customers. Each customer here has a user profile, and some hold their own bucket or encryption key.

**Ticket 1: 403 error on responding to a Safety Case.** This customer reviews that Safety Case from their own bucket. In that arrangement the platform leaves the response to the customer, so there is nothing more for us to submit.

**Ticket 2: 404 error on reading a message.** The next step depends on who holds the bucket. We hold it for this workspace, so look there for the message's Transcript. If the customer had held the bucket, reviewing it would have been their job.

**Ticket 3: bucket activation refused.** The customer's user profile was deleted on our side, and activation of their bucket is now refused. Three things remain to do:

- Delete the bucket's registration.
- Register the bucket again, using the customer's current user profile and a new bucket name.
- Send the customer the new file and commands from **Finish setup**.

**Ticket 4: `key_profile_mismatch` when attaching a customer's key.** The Go service that reads the external key shows the wrong value in `UserProfileID`. The same field is `user_profile_id` by default, `userProfileId` in Java, `userProfileID` in PHP and `UserProfileID` in C#. A wrong or missing value can be repaired by deleting the external key and adding the customer's key again, provided that no workspace uses the key. Confirm that condition before deleting anything.